**Alerts watch the wrong Jobs on an old install. What are they really called?**

*Hey, I'm wiring up monitoring for self-hosted Claude Managed Agents on Kubernetes. It was first installed at 0.15.0 and has `earlierNames: true`. I copied names from the docs and nothing matches.*

That setting keeps the names from 0.15.0 and earlier, so for these objects replace `cma-server` with `cma-onprem`:

- Server Deployment and Service: `cma-onprem`
- Migration Job: `cma-onprem-migrate`
- Per-environment Job: `cma-onprem-environment-<name>`
- Database password Secret: `cma-onprem-db`
- Inference provider credential Secret: `cma-onprem-upstream`

The documented equivalents are `cma-server`, `cma-server-migrate`, `cma-server-environment-<name>`, `cma-server-db` and `cma-server-upstream`. One object breaks the pattern: `cma-server-keys` is `cma-onprem-server` in your cluster. The `cma-server` namespace and `cma-server-image` image keep their documented names.